To estimate what caching was worth on Claude Haiku 5.5, Anthropic took the token counts recorded on October 7, 2026 and priced them twice. One total billed all input at the plain input price. The other handled every session separately, counting the prior prompt of each request as a cache read and the new tokens as a 5-minute cache write. Dividing the first by the second gave 1.7, repeated by an October 8 run. This caching factor compares prices rather than settings, because Claude Managed Agents applies prompt caching itself.